**Getting a `TypeError` from `$client->files->upload(file: fopen('upload_me.txt', 'r'))` in PHP. Surely a file handle is what it wants?**

A bare handle isn't an accepted type. In the Anthropic PHP SDK, the `file:` argument of the Claude Files API upload method takes either a `FileParam` object or a string. A raw `fopen()` handle is neither, so you get the `TypeError`. Wrap the handle with `FileParam::fromResource()`:

```php
use Anthropic\Core\FileParam;

$file = $client->files->upload(
    file: FileParam::fromResource(fopen('upload_me.txt', 'r'), contentType: 'text/plain'),
);
```

The handle is opened the same way as before, and the wrapper also lets you state the content type. This `$client->files` call needs SDK 0.43.0 or later and no beta header, since the Files API is out of beta.